A meal-kit company keeps its tone-of-voice instructions as paragraphs and sends them to Claude as a system message from services in C#, Go, and Java. Each service packs the paragraphs into the same general block list it uses for customer messages.

In the SDK major versions for Claude API version `2026-10-21`, a non-beta system message has a narrower content type that holds `TextBlockParam` blocks:

- C# v13: `SystemMessageParamContent` holds a string or a list of `TextBlockParam`. A `List<ContentBlockParam>` no longer converts to it.
- Go v2: `SystemMessageParam.Content` is a `[]TextBlockParam`.
- Java v3: `addSystemMessage` takes a `SystemMessageParam.Content`, whose blocks are `TextBlockParam`.

So each service passes its text blocks without the general wrapper. In Java, the `ContentBlockParam.ofText` call goes away and the builder method has a new name:

```java
// Before
builder.addSystemMessageOfBlockParams(List.of(ContentBlockParam.ofText(textBlock)));

// After
builder.addSystemMessageOfBlocks(List.of(textBlock));
```